Fifteen minutes is the shortest server timeout a developer can set on a Claude API request, and 60 minutes, the default, is the longest. Any integer in that range is accepted when the request carries the `resumption-2026-10-08` beta header. The value need not stay fixed for a whole turn, because Resumable Messages (beta) lets a resuming request change it. The setting is the top-level field `server_timeout_minutes`:

```json
"server_timeout_minutes": 15
```